The founder of a software startup formed as a Delaware "Inc." asks what the state expects from the company each year and when.

According to the entity-compliance skill, part of the corporate-legal plugin in Anthropic's anthropics/claude-for-legal repository, a Delaware corporation (Inc., Corp.) owes two things, both due March 1. One is the annual report, which captures director and officer information. The other is franchise tax, calculated by the authorized-shares method or the assumed-par-value capital method, whichever is lower. The skill cites 8 Del. C. §§ 501–502 as the statutory basis and marks that citation "[verify current]". The rule is specific to corporations, and the skill gives Delaware LLCs and LPs a different one. It also warns that due dates can change, so the founder should confirm with the registered agent or the Secretary of State before relying on March 1.